Buried in the help desk of a golf tee-time booking service are thirty automation rules written by people who have since left. The developer replacing them plans to delete everything and start clean, without asking which rules work or what agents do with the strange messages that slip past.

That history is worth studying before adding ticket routing with Claude through the Claude API. A review of the current support approach should establish which automated rules or workflows already exist, in what cases they fail, and how edge cases or ambiguous tickets are handled. The reason is practical: knowing more about how humans handle such cases makes it easier to work with Claude on the task. So the developer lists each rule, collects tickets it misrouted and asks agents how they decide on a message that mixes a rain refund with a membership question.